**$8 and $40 per million tokens**

Eight dollars per million input tokens and $40 per million output tokens are the rates that Anthropic lists for Claude Fable 5.2. The comparison it draws is with $10 for input and $50 for output, the per-million-token prices of Claude Fable 5.1. Going from $10 to $8 and from $50 to $40 is a 20% reduction in each case.